An HR systems developer at a hotel group built a table of employees' Claude spending caps. His code turns any empty value into zero, so a senior analyst with no cap at all appears in the table as having nothing to spend.

He has merged two opposite meanings. In the Claude Enterprise Admin API, in public beta for Enterprise plans with usage credits enabled, a spend limit's `amount` is nullable. `null` means unlimited, with no limit. The string `"0"` means usage credits are disabled for that member.

His Python code should test for each case separately:

```python
if amount is None:
    label = "Unlimited"
elif amount == "0":
    label = "Usage credits disabled"
```

Other values are the cap as a string in minor units of the billing currency, such as `"50000"` for 500.00 USD.